**Q: I've got a bundle ID and a domain ID in the Claude Tag API. What URL do I hit to read, edit, or remove that one domain rule?**

All three operations share one path in the beta Claude Tag organization API. A Bundle Domain is an entry through which a Bundle allows or blocks requests to hosts, and each one lives at `/v1/organizations/claude_tag/bundles/{bundle_id}/domains/{domain_id}`. The HTTP method picks the operation:

```
GET    /v1/organizations/claude_tag/bundles/{bundle_id}/domains/{domain_id}
POST   /v1/organizations/claude_tag/bundles/{bundle_id}/domains/{domain_id}
DELETE /v1/organizations/claude_tag/bundles/{bundle_id}/domains/{domain_id}
```

GET is Get Bundle Domain and returns the entry. POST is Update Bundle Domain and changes it. DELETE is Delete Bundle Domain and removes it. The edit is sent as a POST to the same path you read from.